**`/ship` and `/steward` after Claude Ship is turned off**

Claude Ship is the set of GitHub pull request agents made up of Code Review, PR Steward, and Claude Approvals. Turning these agents off does not affect two commands, `/ship` and `/steward`, which stay on. `/ship` runs in Claude Code and gives a local review and fixes on one of your own pull requests. Disabling both commands is a separate step.